**An `edgartools` method the agent expected doesn't exist. What now?**

The `edgartools-sec-data` skill in anthropics/cwc-workshops anticipates this, because the package's API surface evolves. When an attribute or method is missing, the agent should inspect the object with `dir(obj)` or `help(obj)`, or fall back to `filing.text()`, the plain text of the whole SEC filing, and search it in a targeted way. If it takes the fallback, it should note that in its output.

The skill also asks the agent to be polite to EDGAR, the SEC's filing system, by keeping requests to what is needed. It notes that the library caches everything within the session.